**The `error.details.error_code` field in Update Bundle Plugins**

`error.details.error_code` is the field of the response body where Update Bundle Plugins, the beta Claude API method for replacing a Claude Tag Bundle's Plugins, reports its specific error code. Values include `plugin_not_available` and `plugin_limit_exceeded`, both with HTTP status 400. Besides its own codes, the method can return the Claude API's general HTTP errors, as any method can.